A legal operations manager at a software company is tired of copying drafted emails out of text files and into her counsel's mailbox. She would like them waiting there already addressed.

The `/oc-status` skill, from the litigation-legal plugin in Anthropic's claude-for-legal repository, supports this when the Gmail draft-creation MCP is authenticated. That MCP server is an integration configured in the user's environment and is not bundled with the plugin. With it in place, the skill tells Claude to create one Gmail draft per matter with `to`, `from`, `subject` and `body` populated. Each draft sits in the Drafts folder for the user to review and send Monday morning.

If the Gmail MCP is not available or fails, the skill falls back to markdown-only drafts and tells the user, so the status requests to outside counsel still exist as files for manual sending.